**Removing a Bundle Domain in Claude Tag**

Claude Tag has a set of beta organization endpoints in the Claude API, and one of them removes a Bundle Domain. A Bundle Domain is an entry under a Bundle that allows or blocks requests. The method that removes one is called Delete Bundle Domain, and it uses the HTTP verb `DELETE` on this path:

```
DELETE /v1/organizations/claude_tag/bundles/{bundle_id}/domains/{domain_id}
```

The path names two objects, and both placeholders take strings. The first, `bundle_id`, identifies the Bundle and starts with `capp_`. The second, `domain_id`, identifies the Bundle Domain and starts with `apr_`. Because the prefixes differ, a glance at a URL shows whether the two values are in the right positions.

Deletion changes which rule applies to a request. Once the Bundle Domain is gone, the requests that it used to allow or block are decided by what else covers them. This holds in both directions: the outcome for a formerly allowed request and the outcome for a formerly blocked request each come from the remaining coverage.

When the call succeeds, the API answers with HTTP 200 and a small confirmation object named `BetaClaudeTagDeletedBundleDomain`. It has two fields. The `type` field holds the value `"bundle_domain_deleted"`, and the string `bundle_domain_id` holds the identifier that the Bundle Domain had.

```json
{
  "bundle_domain_id": "bundle_domain_id",
  "type": "bundle_domain_deleted"
}
```